To make `httpx.Client` and `httpx2.Client` the same class in an application built on v1 of the Anthropic Python SDK (which uses `httpx2` for HTTP), two statements go at the very top of the entry point, ahead of anything that imports `httpx`:

```python
import httpx2

httpx2.alias_httpx()

import httpx  # resolves to the httpx2 module

assert httpx.Client is httpx2.Client
```

The assertion passes because `httpx2.alias_httpx()` redirects the import. Placed too late, the call fails with a `RuntimeError`. The pattern is for applications, never for a library acting on behalf of its users.